Claude can take on the repetitive work of drafting similar emails for multiple recipients. After building an event tracker, it can write friendly follow-ups to speakers who are missing bios, each referencing that speaker's session topic and the deadline. It can also draft separate emails about scheduling rehearsal time for sessions with complex A/V needs. The user then reviews, personalizes and sends each message.